`loadCases`, `runCase` and `gradeCase` are the three functions to fill in after copying `shared/evals/report/runner-scaffold.mjs` from the Claude API skill into a repository. They match the three parts of an eval: input examples, a way to run the Claude app on each input, and a way to grade each output. This route is for projects with no runner to adapt. A project that already has a runner keeps it, after checking that it has the scaffold's properties before the hillclimb loop, the later rounds that try new variants, begins.